**Q: Where can I see pagination, output formats and `outputSchema` working together in one TypeScript MCP server?**

Look at the complete example in the mcp-builder skill's Node/TypeScript MCP Server Implementation Guide (SDK v2), in the anthropics/skills GitHub repository. It is a single file with two sample tools, and it serves both transports: stdio by default, and Streamable HTTP when `TRANSPORT=http`.

The tools cover different patterns. `example_search_users` demonstrates pagination, the character limit on responses, and the two output formats, Markdown and JSON. `example_get_user` demonstrates a tool that declares an `outputSchema`, which the guide advises only for tools whose output is always JSON.